**Labeling one web request's telemetry with user and tenant in Python**

A Python web service that runs a Claude Agent SDK agent per request can mark all OpenTelemetry spans and events of that request with who made it. The handler reads the user and tenant IDs from its framework's `request` object and encodes them with `quote` from `urllib.parse`, since commas, spaces, and equals signs are reserved. The result goes into `OTEL_RESOURCE_ATTRIBUTES` inside the `env` argument of `ClaudeAgentOptions`, together with the exporter settings.

```python
from urllib.parse import quote

attrs = f"enduser.id={quote(request.user_id)},tenant.id={quote(request.tenant_id)}"

options = ClaudeAgentOptions(
    env={
        # exporter settings also go here
        "OTEL_RESOURCE_ATTRIBUTES": attrs,
    },
)
```